Several model IDs sit in the config file of a sports-league scheduling bot, and its maintainer wants to add a step where Claude enters match results on a federation's website. Which IDs can be used for that step?

The feature in question is the browser use tool on Claude Platform, enabled with `{"type": "browser_toolset_20260801"}` in `tools`. It supports fourteen models:

- Fable: `claude-fable-5-2`, `claude-fable-5-1`, `claude-fable-5`
- Mythos: `claude-mythos-5-2`, `claude-mythos-5-1`, `claude-mythos-5`
- Opus: `claude-opus-5-6`, `claude-opus-5-5`, `claude-opus-5`, `claude-opus-4-8`
- Sonnet: `claude-sonnet-5-6`, `claude-sonnet-5-5`, `claude-sonnet-5`
- Haiku: `claude-haiku-5-5`

The maintainer should compare the config against this list and set `model` in the Messages API request to one of these IDs for the web step. `claude-haiku-5-5` is the only Haiku model listed, and `claude-opus-4-8` is the only one from before version 5. With any of them, the bot runs the browser itself.